**`constant.ValueOf[constant.AgentMessage]()` in Go**

`constant.ValueOf[constant.AgentMessage]()` produces the value of the type `constant.AgentMessage`, which comes from the `shared/constant` package of Claude Go SDK v2 (API version `2026-10-21`). Types like this replace the single-member enum types on required fields. Any variable, struct field, or function parameter in your own code that named a removed enum type should now use the field's new type:

```go
var t constant.AgentMessage = constant.ValueOf[constant.AgentMessage]()
```